**Q: How should I number and label the proposed changes in a Claude API cost-optimization report? Biggest saving first seems natural.**

Number them in the order they get applied instead. Free wins (levers such as prompt caching or batching that don't lower output quality) lead, effort and budgets follow, and model choice comes last. Every change also gets one of three tags: *applied and measured*, *proposed*, or *needs an eval*. For example:

```
1. Prompt caching on the static prefix - applied and measured
2. Batch API for overnight jobs - proposed
3. Lower effort - needs an eval
4. Drop a model tier - needs an eval
```

Ranking by size of saving belongs in the separate shortlist table, which is sorted by savings ceiling.